Mei coordinates volunteers for a food bank whose rosters live in a drive owned by the whole team rather than by one person. She is writing calls to read, duplicate and convert those rosters and needs to know what extra setting such files require.

In the Google Drive API v3, files in a shared drive call for the parameter `supportsAllDrives=true`. The reference in the google-drive-api skill, from the google-drive plugin in anthropics/claude-tag-plugins, says to pass it on the per-file calls that accept it: get, update, copy, delete and download. Reading a roster's metadata looks like this:

```
GET /files/{fileId}?fields=id,name&supportsAllDrives=true
```

One call is the exception. `files.export`, which converts a Google Workspace file to another format, does not take the parameter. When Mei exports a roster she leaves `supportsAllDrives` off, even though the file sits in a shared drive.